**The top two effort levels need thinking on Claude Opus 5**

At effort `xhigh` or `max`, Claude Opus 5 rejects a request that turns thinking off and answers with a 400 error. Code ported from Claude Opus 4.8 can run into this, since the rule arrived as a breaking change with the July 24, 2026 launch. Thinking is on by default in Claude Opus 5, so one fix is to leave it on; the other is to lower effort to `high` or below. The setting to search for in such requests is `thinking: {"type": "disabled"}`.